**The naive MCP host implementation**

A naive Model Context Protocol (MCP) host passes the tool definitions of every connected server directly to the model at the start of each conversation. With a handful of tools this approach is perfectly reasonable. It stops working well when the host has access to dozens of servers that expose hundreds of tools. In that situation the definitions by themselves can take up the majority of the context window before the model has even read the user's message.